A QA analyst is told that the first stage of a Zoom SDK upgrade is ready and that developers want to start the second tomorrow. In her testing, leaving a call sometimes fails. What must she check, and can the team move on?

The Zoom plugin's SDK Upgrade Workflow, in the anthropics/knowledge-work-plugins repository, calls each stage a hop and sets a minimum validation set for every one:

- SDK init/auth
- Join/start/session entry flow
- Core media flows (audio/video/share) if applicable
- Critical product-specific features used by the customer
- Cleanup/leave/disconnect behavior

Her failure falls under the last item. The workflow's instruction is direct: "Do not skip to next hop if the current hop is unstable." The second stage waits until leaving a call works reliably. Because the list is a minimum, she can test more.